# How to set Claude Code's disable variables on Windows

On Windows, you assign Claude Code environment variables in PowerShell or CMD before you launch `claude`. This walkthrough uses four of them.

1. Open PowerShell and assign the variables that you want:

```powershell
$env:CLAUDE_CODE_DISABLE_SHELL_HEAD_START = "1"
$env:CLAUDE_CODE_DISABLE_TERMINAL_TITLE = "1"
$env:CLAUDE_CODE_DISABLE_ULTRATHINK = "1"
claude
```

2. Know what each line changes. `CLAUDE_CODE_DISABLE_SHELL_HEAD_START` (Claude Code v2.1.327 or later) ends the head start that can run shell startup files while Claude writes the session's first Bash command, before the permission prompt for that command. On Windows it turns off PowerShell's early start as well. `CLAUDE_CODE_DISABLE_TERMINAL_TITLE` stops automatic title updates based on conversation context, and with them the background small/fast-model request that generates a session title and the status reports sent to your terminal. `CLAUDE_CODE_DISABLE_ULTRATHINK` (v2.1.316 or later) turns the `ultrathink` keyword off.

3. Confirm a value by printing it, since the assignment prints nothing on success:

```powershell
echo $env:CLAUDE_CODE_DISABLE_ULTRATHINK
```

4. Use the shell, not a settings file, for `CLAUDE_CODE_DISABLE_POWERSHELL_CMD_RM_DENY`, because Claude Code ignores it in a settings file's `env` block. Setting it to `1` (v2.1.283 or later) turns off the PowerShell tool check that denies the `cmd` built-ins `rd`, `rmdir`, `del`, and `erase` on system paths, which include a drive root and your home directory. In CMD the assignment looks like this:

```batch
set CLAUDE_CODE_DISABLE_POWERSHELL_CMD_RM_DENY=1
claude
```

5. To keep a variable for every session, store it and open a new terminal:

```powershell
[Environment]::SetEnvironmentVariable("CLAUDE_CODE_DISABLE_TERMINAL_TITLE", "1", "User")
```